The **Data residency** settings in the Claude Console control which inference geos a workspace allows and which it uses by default. Open `platform.claude.com/data-controls/residency`; should the **Data controls** page appear, go to its **Data residency** section. Pick the workspace from the dropdown beside the heading, set **Allowed** and **Default** under **Inference geo**, click **Save**, and then click **Confirm**. Missing or disabled menus can mean your role doesn't permit the change, in which case an organization admin can make it.